# Troubleshooting: An MCP Server Card Disagrees with `server/discover`

**Symptom.** A Model Context Protocol (MCP) client reads a server's MCP Server Card, the static metadata document that describes the server before connection. It then connects, calls the `server/discover` RPC, and finds a different identity, endpoint or protocol version.

**Background.** The two mechanisms deliver overlapping information by different routes. A Server Card offers out-of-band, HTTP-oriented discovery through public, cacheable and indexable metadata that can tell a client where to connect. The `server/discover` RPC answers live and within the protocol, consistently across transports, once the endpoint is known and reachable.

**Fix for the client.** SEP-2127, which introduced Server Cards, says that clients SHOULD prefer the live `server/discover` values when the two disagree.

**Fix for the server.** The card and the RPC SHOULD remain aligned in identity, endpoint and protocol-version metadata, so the operator brings them back into agreement.

**Where to check the rules.** SEP-2127, titled "MCP Server Cards - HTTP Server Discovery", is an Extensions Track proposal created on 2026-01-21 that reached Final status. It is preserved as a historical record of the design as accepted, and protocol changes made after finalization do not appear in it. The current MCP specification and its changelog hold the authoritative requirements.

Field-level questions are not answered by the SEP either. It charters the Server Card extension and names the Working Group and maintainers, while the normative wire format lives in the `modelcontextprotocol/experimental-ext-server-card` GitHub repository. That repository maintains the schema, the field definitions, the discovery mechanics and the full security analysis.